A controller at a mid-sized distributor dreads the last week of each month. Entries, reconciliations and variance explanations are all built by hand from old files, and audit preparation follows straight after. He wants ready-made starting points instead of a blank chat.

The Finance plugin, which he can add for use in Claude Cowork, is built for this work. It streamlines finance and accounting workflows, from journal entries and reconciliation to financial statements and variance analysis, and it speeds up audit prep and month-end close. The plugin ships with `/journal-entry` and seven other close-week skills, already structured to read source documents and produce a structured accounting record. He installs it with the Add button. If an admin manages plugins at his company and Finance is not available yet, he can skip it for contract to ledger extraction, whose prompt works without the plugin.